**Async tools on the Messages API, step by step**

The async tools pattern, launched on the Messages API on December 9, 2026 for supported platforms and models, had three parts. First, the application replied to a slow tool call immediately, using a `tool_result` block that contained:

```json
"status": "running"
```

Second, Claude carried on with its work. Third, the application sent the tool's result once it was ready. A new wait tool completed the pattern: when the application declared it in `tools`, Claude called it whenever it had nothing else to do or say until a result arrived.